The organization sign-in that connects Claude Code to an Enterprise Admin Console organization lasts up to about a month. When Claude Code says that the organization sign-in has ended, the developer runs `claude auth login` again. If the organization also uses a second sign-in for a gateway, Amazon Bedrock proxy, or cloud provider, the developer repeats it too, with `/login` in Claude Code or, where VS Code users need it, `claude auth login --organization-gateway` in a terminal.